**`WebSearch(some words)` permission rules**

`WebSearch(some words)`, a Claude Code deny or ask rule with text inside the parentheses, isn't matched by permission checks. Claude Code 2.1.359 (January 5, 2027) added a startup warning for rules written that way. The plain tool name is the form to use, and it covers every search.

```
WebSearch(some words)   not matched; warning at startup
WebSearch               covers every search
```